Two messages share the `400` code `runner_pool_restricted` in the Claude Tag API (beta, Claude Enterprise organizations only), one for each direction:

```text
settings.environment_id: names a restricted runner pool, which an organization owner chooses in claude.ai
```

```text
settings.environment_id: this place runs on a restricted runner pool, which an organization owner changes in claude.ai
```

The first refuses a move onto such a pool, and the second refuses a move off one. "Place" means a channel or workspace. An organization owner makes either change in claude.ai.